Refusal-fallback middleware, the opt-in Anthropic SDK interceptor for requests Claude declines, sends its second request only through the middleware registered after it. Take a client with three middleware in this order: an annotator, the refusal-fallback middleware, a logger. A `client.beta.messages` request (Python spelling) passes through all three and returns `stop_reason: "refusal"`. The request resent to the fallback model then passes through the logger but not the annotator. Any middleware that should see or change the fallback request has to be registered later than the refusal-fallback middleware.